**Five wrong assumptions about Anthropic organization webhooks**

Each belief below is false for organization webhooks, the beta Claude API feature that delivers events about your organization to endpoints you register.

**"Sending `enabled_events: []` unsubscribes the endpoint."** It doesn't. A non-empty list in an update replaces the whole set of event types, but an empty one is not treated as clearing, and the endpoint keeps what it had. Pause deliveries with `"state": "disabled"`, or delete the endpoint.

**"Failed deliveries queue up until my server returns."** Retries happen a few times over the next few minutes. Once every attempt has failed, Anthropic drops the event, which means a brief outage can cost you events.

**"Each event arrives exactly once."** Duplicates are possible. The copies share an event `id`, the same value that appears in the `webhook-id` header, and that is the value to deduplicate on.

**"With no user profile event, I can't know about enforcement."** Anthropic doesn't send the two user profile events at all. A catch-up check covers the gap: confirm first that the endpoint's `state` is `enabled`, then list your user profiles by enforcement status. Any profile absent from those lists has no open enforcement action.

**"Endpoints can be managed only through the Admin API."** Someone with the `admin` organization role can use the Claude Console for endpoints that cover encryption key events and customer-owned storage events. The controls are on the **Organization** tab at platform.claude.com/settings/webhooks. The signing secret appears there once, at creation or when the secret is replaced.